**Conversation state in the Anthropic API**

Conversation state is the record of what the user and Claude have said so far in an exchange. With the Anthropic API, handling that state is the developer's responsibility. The API and Claude store no messages, so a multi-turn conversation, in which Claude remembers context from earlier messages, works only when the application's own code keeps track of those messages and supplies them to Claude.